Three developers at an online furniture shop each keep a private script that creates or edits the customer-support agent through direct API calls. Nobody can say who last changed its setup, and changes never pass through code review.

For most users of Claude Managed Agents (beta), the recommended practice is to define agents and environments as version-controlled files and sync them with the CLI command `ant apply`. The team puts those definitions in its repository, reviews edits as it does any other file, and then runs:

```
ant apply
```

The Managed Agents REST endpoints remain underneath: they are the API that both the CLI and the SDKs drive. The private scripts and `ant apply` therefore reach the same underlying API, and the files give the team one tracked copy of each definition.